**Editing Docs, Sheets and Slides live with Claude**

A person who wants Claude's help changing a document in Google Docs, a spreadsheet in Google Sheets or a presentation in Google Slides needs more than the ability to search for and read a file. Live editing of all three is available through connectors, the integrations that tie Claude to other services. The ones that provide it are the Google Workspace connectors.